The WIF Admin API on Claude Platform manages three kinds of resource: service accounts, federation issuers and federation rules. It belongs to the platform's organization management area, alongside the Admin API features for members, invites and keys. A developer working with any of those three federation-related resources uses the WIF Admin API to manage them.